Deng, a podcast producer, starts a cloud Cowork task in Claude Desktop and points it at a folder of episode transcripts on his laptop. He has assumed that, because the folder is on his own disk, the work happens there too. Then the question about allowing the folder shows wording he hasn't seen before.

That wording came with Claude Desktop v1.24012.0 (2026-07-21), which updated the folder access prompts for cloud Cowork tasks. The prompts now note that files Claude uses leave the user's device and are processed on Anthropic's servers. For Deng this means that the transcripts Claude uses in the cloud task are sent off the laptop for processing on Anthropic's servers. He reads the prompt with that in mind before he allows the folder.